A game studio already runs a Claude coding agent with the text editor and bash tools. It works well until the context window, the content the model can see at once, resets and notes like "the physics tests are flaky" vanish. The lead developer wants those facts retained but worries that a new tool would disturb a setup that works.

The memory tool in the Claude API is orthogonal to other tools: it doesn't change how they behave. It gives Claude a place to write down facts and retrieve them later, when they would otherwise be lost at a context window reset. The studio adds one entry to its existing array:

```json
{
  "tools": [
    { "type": "text_editor_20250728", "name": "str_replace_based_edit_tool" },
    { "type": "bash_20250124", "name": "bash" },
    { "type": "memory_20250818", "name": "memory" }
  ]
}
```

Editing files and running commands continue as before.